Nervous about cleanup work, a developer at an astronomy-club newsletter tool has avoided touching his Terraform layout for months. He wants to rename a block, let go of an old Claude resource while leaving it running, and shield the production workspace from careless edits.

Each goal has a matching construct when using the Anthropic Terraform provider, and none of them archives anything.

For the rename, a `moved` block changes the resource's address, meaning its name within Terraform. It can't change the resource's type, and an attempt stops the plan with `Unable to Move Resource State`.

For letting go, a `removed` block ends Terraform's management of the resource when it contains:

```hcl
lifecycle { destroy = false }
```

For the production workspace, or anything else that a mistaken plan must never archive, he adds:

```hcl
lifecycle { prevent_destroy = true }
```